`call_tool` in the Python MCP SDK (2.4.0 or higher) validates each result against the output schema that the Model Context Protocol tool declared. A result that doesn't match causes an error of a different type than `MCPError`. In the 2026-07-28 MCP client tutorial, the handler around the call catches only `MCPError`, so the mismatch is not returned to Claude as a failed tool result. It ends the query, and the user sees the error.

```python
try:
    # call_tool validates the result against the declared schema.
    result = await self.client.call_tool(tool_use.name, tool_use.input)
except MCPError as error:
    ...  # a schema mismatch is not caught here
```